**What Chat and Cowork unified covers**

Chat and Cowork unified, the reporting line for the new unified Claude experience on Team plans, takes in three kinds of activity from a member who has access to that experience. The first is the member's chats. The second is their cloud sessions, which run in an Anthropic-managed cloud environment when a task needs to run code or work with files. The third is their use of the Cowork desktop app.